For a fitness-coaching app on the Claude API, a data engineer is building a filter dropdown over records of Anthropic staff activity. His workaround scans past records to discover which explanations exist, so the dropdown stays nearly empty.

Scanning is unnecessary. In Access Transparency, the feature that writes `anthropic_access` and `cmek_preserve` events to the Compliance API Activity Feed, the explanation is the `reason_code` field, an enum whose set of values is closed. There are four codes:

- `safety_review`
- `incident_response`
- `policy_violation_investigation`
- `csae_report`

The engineer can list these four values in the dropdown directly. The first two describe content that was viewed, and the last two describe content that was preserved. Anthropic will update its Access Transparency documentation in the event that it introduces a new code, so that is where he checks for additions.